`server-side-fallback-2026-07-01` is the beta header for server-side refusal fallbacks on the Claude API, the feature that names a backup model for a refused request. In the Anthropic Ruby SDK, it accompanies a `fallbacks:` parameter on the beta messages call. That parameter is an array of hashes with a `model` key, for example `[{model: "claude-opus-4-8"}]`.

```ruby
response = client.beta.messages.create(
  model: :"claude-fable-5-2",
  max_tokens: 16000,
  fallbacks: [{model: "claude-opus-4-8"}],
  messages: [{ role: "user", content: "What is the capital of France?" }],
  betas: ["server-side-fallback-2026-07-01"]
)
```